Diego asks his vector search for 20 passages from a set of appliance manuals and hands them to Claude to pick the best three. His code assumes that the list always has 20 entries.

That assumption did not hold in the Claude Cookbook's retrieval augmented generation guide (July 2024). Its Python function `retrieve_advanced` requests `initial_k` candidates, 20 by default, before re-ranking:

```python
initial_results = db.search(query, k=initial_k)
reranked_results = rerank_results(query, initial_results, k=k)
```

In the recorded Level 3 run (Claude 3 Haiku generating, Claude 3.5 Sonnet judging), the search often passed fewer candidates to the re-ranker, for example 18, 9, 4 or only 2. A re-ranking step therefore cannot count on a full set. The guide's `rerank_results` prints `len(results)` on each call and drops indices that are out of range, which Diego can copy:

```python
relevant_indices = [idx for idx in relevant_indices if idx < len(results)]
```